**Q: I'm building an MCP server for our database, and I can't decide whether it should be a "tools server" or a "resources server". Do I have to pick one kind?**

You don't. A single Model Context Protocol (MCP) server that provides context about a database can combine all three server primitives. It can expose tools, which are executable functions, for querying the database. It can expose a resource, which is a data source for context, containing the database schema. It can also expose a prompt, which is a reusable template, holding few-shot examples for interacting with the tools.

A client would discover these through the `*/list` methods, then read the schema with `resources/read`, fetch the examples with `prompts/get` and run queries with `tools/call`.